The job of the Usage and Cost Analytics API is to report two figures for an organization that uses Claude: its token usage and its costs. Anthropic offers it to Claude Console organizations and Claude Enterprise organizations alike. On the Enterprise side, it accepts an Analytics API key, which is an Enterprise Admin API key created in claude.ai with the `read:analytics` scope. It answers questions about consumption and spend, while product analytics such as daily Claude Code productivity metrics or Enterprise adoption figures come from other APIs.